Your server API key comes out of the setup process for self-hosted Claude Managed Agents, which generates it. Within your deployment (one or more servers, their database, and your sandboxes), it fills the position that a Claude API key fills with the hosted service, the Managed Agents service as Anthropic runs it. In both cases the key authenticates requests to the Managed Agents API. A Claude API key can still have a place in a self-hosted deployment, as the inference credential that the server uses for model calls.